A freelance developer is building an internal admin panel for a client's Claude API organization. The panel has screens for federated identity settings, and she needs to know which buttons each screen should have.

The Claude API's Federation endpoints, which manage workload identity federation (WIF), give her the list. Federation issuers and federation rules each have the same five operations: create, list, get, update and archive. Her issuer screen and her rule screen can therefore offer matching actions, one built on `/v1/organizations/federation_issuers` and the other on `/v1/organizations/federation_rules`.

Federation rule workspaces, meaning the workspaces attached to a rule, have three operations: add, list and remove. These live under `/v1/organizations/federation_rules/{federation_rule_id}/workspaces`. That makes thirteen endpoints in all. Each requires an OAuth access token with the `org:admin` scope, and none accepts an Admin API key.